Switching an agent from `claude-sonnet-5-6` to `claude-opus-5-6` does not lift the beta requirement in Claude Managed Agents, because agent configurations have beta status on every model. These configurations are the saved, versioned definitions that sessions reference by ID. Using them calls for a beta header, which is how Claude Platform gives access to experimental features. The required one is `managed-agents-2026-04-01`.